**Q: Our portfolio system only runs reports and returns no holdings. My understanding is that `/pre-meeting` won't ask me to pick a book of record then. Correct?**

Correct. In Claude for Financial Advisors, the `/pre-meeting` skill divides custodian data into a group shared with the portfolio platform (balances, holdings and the like) and a custodian-only group. A report-only system supplies none of the shared group, so nothing is asked, and the custodian's read carries both groups. The platform's reports still run for what a custodian doesn't report. The custodian's read also carries both groups when no portfolio platform is connected. If an advisor names the portfolio platform as book of record, the custodian is read for the custodian-only group alone.